"Was this environment always scoped to the whole organization?" Marcus, an IT lead at a university lab, recalls it being tied to one account, but nobody remembers for certain.

The answer is in the Claude Compliance API. When an environment's visibility scope changes, the `environment_updated` activity from `GET /v1/compliance/activities` includes an entry of type `visibility` in its `updates` array. The entry holds `previous_scope` (before the change) and `current_scope` (after it), and each takes `"account"`, `"organization"` or `"unspecified"`. A move of the kind Marcus suspects would look like this:

```json
{"type": "visibility", "previous_scope": "account", "current_scope": "organization"}
```

Both scope fields are optional and may be null, so any script Marcus writes has to cope with a missing or null value on either side. The activity's `actor` shows who made the change.